**Q: Getting `block_binding: Extra inputs are not permitted` (400) from Claude. Wrong field name?**

The name is fine, but `thinking.block_binding` is a beta feature and the request lacks its header. Where the thinking binding controls beta is offered, add it:

```
anthropic-beta: thinking-binding-controls-2026-08-01
```

On a platform without that beta, take `block_binding` out of the request and use strip-and-retry. That is the recovery for the `Invalid signature in thinking block` 400: delete the named thinking block and all later ones, keep text and tool calls, and resend. Delete every thinking block if the history has `role: "system"` messages or two same-role messages in a row.